**`ui_state_templates` and `component_templates` messages**

`ui_state_templates` and `component_templates` are the WebSocket messages that the email agent demo server (anthropics/claude-agent-sdk-demos) sends as the initial templates when a client connects. Each has a `templates` array. In the first, the elements are `UIStateTemplate` objects, which describe state structures. In the second, they are `ComponentTemplate` objects.

```typescript
{
  type: 'ui_state_templates',
  templates: UIStateTemplate[]
}

{
  type: 'component_templates',
  templates: ComponentTemplate[]
}
```